**Which tools does Claude get from the Guru integration? I need the exact names.**

The Guru MCP Server, which connects Anthropic's Claude to a company's knowledge, provides six tools according to its listing in the Claude marketplace:

```
answer_generation
create_draft
search_documents
update_card
list_knowledge_agents
get_card_by_id
```

All six names are lowercase with underscores between words. Two of them refer to cards (`update_card` and `get_card_by_id`), and the rest refer to answers, drafts, documents and knowledge agents. Guru's listing at claude.com/marketplace/plugins/guru gives the tool names only, without parameters or individual descriptions, under the overall summary "Search and interact with your company knowledge."